**`onMeetingBreakoutRoomStatusChanged:` (Zoom iOS Meeting SDK)**

`onMeetingBreakoutRoomStatusChanged:` is a method of the `MobileRTCMeetingServiceDelegate` protocol that an iOS app implements to follow the state of Zoom breakout rooms. As the Zoom plugin's breakout rooms reference presents it, the method receives a `MobileRTCBreakoutRoomStatus` argument named `status`. The three values handled are `MobileRTCBreakoutRoomStatusNotStarted`, `MobileRTCBreakoutRoomStatusStarted` and `MobileRTCBreakoutRoomStatusClosed`.

```objc
- (void)onMeetingBreakoutRoomStatusChanged:(MobileRTCBreakoutRoomStatus)status {
    switch (status) {
        case MobileRTCBreakoutRoomStatusNotStarted:
            NSLog(@"Breakout rooms not started");
            break;
        case MobileRTCBreakoutRoomStatusStarted:
            NSLog(@"Breakout rooms started");
            break;
        case MobileRTCBreakoutRoomStatusClosed:
            NSLog(@"Breakout rooms closed");
            break;
    }
}
```